**Q: What tools does Claude get from Horizon3 NodeZero?**

The Horizon3 NodeZero plugin's listing in the Claude marketplace shows seven tools:

- `fetch_h3_graphql_docs`
- `get_h3_terminology`
- `get_pentest_details`
- `get_vulnerability_details`
- `run_h3_graphql_query`
- `run_h3_graphql_request`
- `setup_pentest_scope`

Three of the seven have `graphql` in their names: `fetch_h3_graphql_docs`, `run_h3_graphql_query` and `run_h3_graphql_request`. Another three begin with `get_` and refer to terminology, pentest (penetration test) details and vulnerability details. The remaining tool is `setup_pentest_scope`. The plugin that provides them is described as launching NodeZero autonomous pentests, searching and analyzing previous pentest results, and verifying remediations.